Holding the link is enough to open it. That is how links from the Claude API's Create Action URL endpoint (`POST /v1/user_profiles/{user_profile_id}/action_urls`) behave up to the `expires_at` time, after which they stop working. Such a link is meant for the person who takes the requested action, for example an end-user enrolling in a program. It appears in the `url` field of the `UserProfileActionURL` response object.